**Help me settle a code review debate. In this Claude Haiku 4.5 exchange, which line makes the reasoning disappear? My reviewer says line 3.**

```text
1 User:      What's the weather in Paris?
2 Assistant: [thinking 1] [tool_use]
3 User:      [tool_result]
4 Assistant: [thinking 2] [text]
5 User:      [text]
```

Line 5 does it. Claude Haiku 4.5 by default keeps thinking blocks only for the turn in progress, and it strips earlier ones when a user message that isn't a tool result arrives. Line 3 is a `tool_result`, so `thinking 1` is still in context at that point. The new user text on line 5 removes both `thinking 1` and `thinking 2`. With prompt caching, the messages cache then misses starting at `thinking 1`, the first block removed.